# Choosing expiry values for an EFS bucket

The CloudFormation template that builds an S3 bucket for Enterprise Frontier Safeguards (EFS) on Claude Platform has two expiry parameters. Only one of them is normally yours to choose.

| Parameter | Default | Range | Governs |
|---|---|---|---|
| `TranscriptsExpiryDays` | 28 | 1 to 28 | Transcripts |
| `ReviewExpiryDays` | 2555 (about 7 years) | 1 to 9999 | Review files: cases, summaries, notices and your responses |

**Leave `TranscriptsExpiryDays` at 28** unless Anthropic gives you a different number. An expired transcript turns into a noncurrent version, which itself expires 3 days later.

**Treat summaries as short-lived.** A review summary expires after whichever of the two values is shorter, so with both defaults it lasts 28 days.

**Set `ReviewExpiryDays` with a margin.** The clock starts when a file is written or replaced, and it does not wait for a review to finish. Ask Anthropic for the time allowed to respond to a case, and choose a number at least 8 days longer.

**Count the second period.** A review file that expires, is replaced or is deleted remains as a noncurrent version for `ReviewExpiryDays` once more, which lets you read a case's earlier versions. Summaries are capped at 3 days in that state. Immediate removal means deleting every version of the file.

**Think before lowering the number.** A new value covers files already stored, so a reduction can expire older files and clear out earlier versions.

To apply a change, rerun your deploy command with its `--parameter-overrides` part and add `ReviewExpiryDays=<days>`. A parameter that you omit keeps its previous value, whatever the template file says. Do not alter `BucketName`, `OrganizationId` or `UserProfileId` in that run: on a stack already in use, changing any of them cuts off Anthropic's access to the bucket.